**Adding a marketplace that settings already declare**

User settings or managed settings can declare a plugin marketplace, with its source, under `extraKnownMarketplaces`. If you then add a marketplace whose `marketplace.json` has that same `name` but you give a different source, Claude Code rejects the attempt and nothing gets registered. The refusal reads:

```text
Cannot add marketplace "<name>": its source doesn't match its extraKnownMarketplaces entry in user or managed settings
```